An online bakery asks `claude-opus-5-6` which box size suits an order, A, B or C, and passes the reply to a packing printer. The Python code takes the first block of the response as is, so a leading `thinking` block or a stray newline could send garbage to the printer.

A short check on `message`, the Messages API response, closes both gaps:

```python
answer = next(
    (block.text.strip() for block in message.content if block.type == "text"), None
)
if answer not in ("A", "B", "C"):
    raise ValueError(f"Unexpected answer: {answer}")
```

Selecting by `type` finds the text whether or not Claude thought first, and `strip()` removes surrounding whitespace. With no `text` block, `answer` is `None` and fails the test too. The check is needed because a system prompt asking for only a letter doesn't guarantee it. After a failure, `stop_reason` indicates the next step.